**Q: Can I exempt our whole private range with `10.0.0.0/8` in `NO_PROXY`? Or add `*` to the list as a wildcard?**

Neither works in the Claude Desktop on 3P agent, the Claude Code engine that runs sessions in the Claude and Code tabs. IP addresses in `NO_PROXY` match literally, and CIDR ranges such as `10.0.0.0/8` are not supported. Each address you want to exempt has to appear as its own entry, or you can exempt hosts by name with a leading-dot suffix such as `.example.corp`.

The asterisk has one meaning: it disables the proxy entirely, and only when `*` is the whole value of `NO_PROXY`. Placed inside a list alongside other entries, `*` is not a wildcard.